**Third parties behind targeted marketing on Anthropic websites**

Targeted marketing on Anthropic websites uses no first-party cookies; the Marketing category comes entirely from Google, Facebook, Reddit, TikTok, Twitter and Microsoft, and the Services can be delivered without it. On .anthropic.com and claude.ai, two 90-day cookies are TikTok's `_ttclid` and Facebook's `_fbp`. The 1-year cookies there are Reddit's `_rdt_cid` and `_rdt_uuid`, and the 2-year cookie is Facebook's `_fbc`.